**Two limits on one request: Resumable Messages on Claude Models on Google Cloud (Anthropic managed)**

Resumable Messages (beta, header `resumption-2026-10-08`) lets a turn that stops early continue in a later request by means of a resumption token. On Claude Models on Google Cloud (Anthropic managed), two separate time limits decide whether a long request returns that token.

The first limit belongs to the API. The server timeout is the time that the API spends on one request, and it defaults to 60 minutes. With the feature enabled, a request that reaches it ends in a 200 response with `stop_reason: "server_timeout"`, sometimes before the configured value. When the response includes a token, the client resumes it the same way as a `max_tokens` stop. A `timeout_error` response comes back only when the request produced no new output or the API could not stop it cleanly.

The second limit belongs to the platform. A request there can end after 30 minutes, and a request that ends this way leaves no resumption token behind.

At the default setting, the platform limit arrives first. This explains a recognizable symptom: a lengthy request that stops near the half-hour mark with nothing to resume from may have met the platform cutoff, which comes well before the 60-minute default.

The remedy is to move the API's limit ahead of the platform's. Send the beta header and add a top-level field:

```json
{"server_timeout_minutes": 25}
```

In general the field takes any integer from 15 to 60. On this platform the range to use is narrower, from 15 at the bottom to 29 at the top. A value of 30 or more would no longer be earlier than the point at which the platform can end the request, so the turn might not get the chance to pause.